A podcast producer's capture tool already saves the pictures from a meeting, but the result is silent, and his developer wonders where the sound comes from. In the Zoom Windows Meeting SDK, raw audio arrives in PCM format through its own callbacks, separate from video. Setup has three parts, as shown in the Zoom plugin's raw video capture guide. The app writes a class deriving from `IZoomSDKAudioRawDataDelegate`, here named `ZoomAudioRawDataDelegate`, which overrides the audio callbacks `onOneWayAudioRawDataReceived` and `onMixedAudioRawDataReceived`. It then obtains an `IZoomSDKAudioRawDataHelper*` from `GetAudioRawdataHelper()` and subscribes an instance of the delegate:

```cpp
IZoomSDKAudioRawDataHelper* audioHelper = GetAudioRawdataHelper();
ZoomAudioRawDataDelegate* audioDelegate = new ZoomAudioRawDataDelegate();
audioHelper->subscribe(audioDelegate);
```

The function name is spelled with a lowercase "d" in `Rawdata`, unlike the helper's type name.